The `stop_reason` check comes before any parsing of Claude structured outputs. JSON output is parsed only on `end_turn`. A strict tool's input is parsed, and tools are run, only on `tool_use`. Other values, including `max_tokens` and `refusal`, mean that the output might not match the schema. This Python SDK snippet applies the rule to a `response` returned by `client.messages.create` with a JSON output schema:

```python
if response.stop_reason == "end_turn":
    texts = [block.text for block in response.content if block.type == "text"]
    data = json.loads(texts[-1])
else:
    print(f"No usable output: {response.stop_reason}")
```